One conversation cached on two models normally means two caching charges. This happens on the Claude Messages API when the first model refuses and the developer retries elsewhere. To avoid the second charge, copy the token from the refused response into the retry. With that token attached, the retry is priced as if the new model had carried the conversation all along. The feature is called fallback credit. It is a beta, enabled by sending `fallback-credit-2026-07-01` with the original request and with the retry.